A prompt edit that lifts the train score of a Claude app's eval but leaves the held-out score flat has often been overfit. The quickest way to get there is to paste particular nouns or phrases from the train cases into the prompt. During hill-climbing (repeatedly changing the app and rerunning a fixed eval), the remedy is to write about how the app goes wrong rather than about what the failing cases happened to contain. This guidance for change proposals is called "generalize, don't memorize."